`issuer-files` is the directory that holds the public keys for agent identity in self-hosted Claude Managed Agents, the keys that MCP servers or gateways use to check tokens your server signs. This command writes them to `issuer-files/.well-known/`:

```bash
CMA_AGENT_IDENTITY__ISSUER=https://agents.example.com \
CMA_AGENT_IDENTITY__KEY_FILE=./agent-identity/signing-key.pem \
  ./cma-server export-issuer -out issuer-files
```

Serve the directory at the root of the issuer's hostname, here `agents.example.com`, with the content type `application/json`. Repeating key creation and this export can overwrite your key and publish another, which makes receivers refuse your servers' tokens.